**My approval UI is asynchronous. Can the TypeScript desktop toolset's approval hook wait on it?**

Yes. In the Claude TypeScript SDK's beta computer toolset, `confirm` can be an `async` function that returns `Promise<boolean>`. Its argument is a `BetaComputerConfirmContext`, where `ctx.member` names the tool and `ctx.input` holds the call's input.

```typescript
import type { BetaComputerConfirmContext } from "@anthropic-ai/sdk/helpers/beta/toolsets";

const ASK_FIRST = new Set(["type", "key", "hold_key"]);

async function confirm(ctx: BetaComputerConfirmContext): Promise<boolean> {
  if (!ASK_FIRST.has(ctx.member)) {
    return true;
  }
  return askUser(`Allow the "${ctx.member}" tool with this input?\n${shown(ctx.input)}`);
}

const desktop = new MyDesktop(display, { confirm });
```

Here `askUser()` is your UI call, `shown()` is a helper in your code that prepares the input for display, and `MyDesktop` is your subclass of `BetaAbstractComputerToolset20260801`. Any tool outside `ASK_FIRST` is approved automatically, including tools that you implement later.